**If I switch off the advisor on a `multiagent_20261001` agent, will my custom `subagents` and `workflows` settings reset to defaults?**

They stay as stored. On a Claude Managed Agents agent that already has the `multiagent_20261001` type, any setting that an update leaves out keeps its value, so this block is enough:

```json
{
  "multiagent": {
    "type": "multiagent_20261001",
    "advisor": { "type": "disabled" }
  }
}
```

The rule also explains why the explicit `{"type": "disabled"}` is needed. An update that merely omits `advisor` keeps the advisor model in place.

One update behaves differently: the move from `coordinator` to `multiagent_20261001` replaces the whole `multiagent` block, and omitted settings take their defaults. Multiagent orchestration is in beta, and neither this type nor advisor models are available on Amazon Bedrock.